While testing a recipe-import agent, a developer notices that approvals are remembered on cooking sites but requested again and again on a tab with no web address. It looks like a caching bug.

The behavior is intended in Anthropic's example `confirm` callable for the Claude SDK browser toolset (beta, Python and TypeScript). That callable remembers an approval for one input on one page, but a tab with no web origin is excluded. When the URL is missing, or its scheme is neither `http` nor `https`, every `javascript_exec` or `file_upload` call goes to the person:

```python
from urllib.parse import urlsplit

page = context.tab_url
if page is None or urlsplit(page).scheme not in ("http", "https"):
    return ask_user(question)  # never cached
```

`ask_user()` is the developer's own prompt function. TypeScript reads the scheme with `URL.parse(page)?.protocol` and compares it with `"http:"` and `"https:"`, colons included.